**Q: Don't we need to collect a lot more data before it's worth asking Claude to visualize our programs?**

No, you can begin with the data you have today. Upload it to Claude, see what patterns emerge, and then build on that foundation.

Use an XLSX or CSV file with columns for the metrics you track, including time periods, program names, and the measurements that matter to your stakeholders. Claude will identify missing values, inconsistent formats, and outliers, then suggest fixes before visualization. More complete data does produce richer analysis, so it is worth improving over time, but a single dashboard for your most important program is a reasonable first project with your current records.